**Q: I expected to write a dispatcher loop in Python so my Claude agent could split up jobs. Someone told me Managed Agents does this with one parameter. Which one?**

It's the `multiagent` parameter on `client.beta.agents.create`. For an agent that delegates to copies of itself:

```python
agent = client.beta.agents.create(
    name="Research assistant",
    model="claude-opus-5-6",
    system="Delegate each independent sub-question to a copy of yourself. When a request needs dozens of sources read, start a workflow run.",
    multiagent={"type": "multiagent_20261001",
                "subagents": {"type": "enabled", "predefined_agents": [{"type": "self"}]},
                "workflows": {"type": "enabled"}},
)
```

`predefined_agents` holds the roster of agents it may delegate to, here only itself. `workflows` keeps dynamic workflows on, which is why the prompt says when to start a run. You write no orchestration code, since the coordinator gets delegation tools automatically and decides when to use them. Claude Managed Agents is in beta, and the SDK sets the `managed-agents-2026-04-01` header for you.